# Decision guide: which `Ctrl+R` search are you using in Claude Code?

`Ctrl+R` searches the history of prompts you have typed in Claude Code, but its behavior depends on the renderer. The classic renderer runs an inline search in the prompt input. Fullscreen rendering opens a search dialog instead. Several keys mean different things in each.

| Goal | Classic inline search | Fullscreen dialog |
| :- | :- | :- |
| Narrow results | Type a query | Type to filter |
| See the match | Shown in the prompt input | Preview pane shows the start of the highlighted match |
| Move between matches | `Ctrl+R` again, toward older ones | `Up` and `Down` |
| Choose scope | Fixed at all projects | `Ctrl+S` cycles this session, this project, all projects |
| Take a match into the input | `Tab` or `Esc` | `Enter` or `Tab` |
| Run it immediately | `Enter` | `Enter` only places the match |
| Cancel | `Ctrl+C`, or `Backspace` on an empty search | `Esc` |

**If you want to edit before sending,** press `Tab`, which puts the match in the prompt input in both renderers. Avoid `Enter` in the inline search, because it accepts the match and executes it at once.

**If you want to back out,** watch `Esc`. It cancels the dialog, yet in the inline search it accepts the current match. There, `Ctrl+C` cancels and restores your original input.

**If results from other projects get in the way,** the fullscreen dialog lets you restrict the scope. The inline search always covers every project.

**If all you remember is a long paste,** such as an error log, press `Ctrl+R` and type a word that appeared in it. That works on Claude Code v2.1.314 or later.